**Capping a write approval at one task or session**

To keep a user's permission for a local Microsoft 365 connector write tool from outliving the task or Code session where it was granted, an administrator changes one key ahead of device updates to Claude Desktop 20.12914.0 or later. Earlier **Always allow** choices from Code sessions then go unused. The key is `mcpPersistentAlwaysAllowEnabled` or `mcpWriteToolsAlwaysAllowEnabled`, with the value `false`. Auto mode and bypass permissions mode gain no prompt from either; a prompt in every mode comes from `"ask"` in the connector entry's `toolPolicy`.